deepline-ads-audiences is a skill included in Deepline, a go-to-market plugin listed in the Claude marketplace. It matches a customer list against first-party records and creates advertising audiences, either Google Customer Match or Meta Custom Audiences. It can also replace a Meta audience that already exists.